Three lines on a code-review checklist for a Python apartment-maintenance chatbot keep getting missed: add the special header, mark the first request differently from later ones, and drop the instructions and tool list after turn one. The bot runs on `claude-opus-5-6` and has the Claude API hold the conversation between turns.

That server-side storage is message threads, a beta feature, and the SDK thread helper makes all three checklist lines unnecessary. It puts the `message-threads-2026-08-12` beta header on every request that uses the thread. Its first turn is a create request (`"thread": {"type": "create"}`), the kind that carries the full conversation, `system`, and `tools`. Every turn after that is a continue request, which holds only the new messages and omits `system` and `tools`; the thread keeps the values from the create request. The developer passes each tenant message to `send()` and never picks the request type.